`isFamilyDefault` is a mark on a model list entry that Claude Desktop on third-party (3P) 20.10192.0 or later prefers when it moves work, such as a scheduled task run or a project chat, off an overloaded or failing model. The app selects up to two other Opus models and one Sonnet model from the configured list. Marked entries come first, followed by the newest models. Any model with a smaller context window than the one the work uses is excluded from the candidates.